**Claude answers "disabled" in a marketing channel**

Priya runs campaigns and mentions Claude in her team's Slack channel to draft a launch recap. The reply reads: "Claude is disabled in this channel. Your admin can re-enable it here." She wonders whether she typed something wrong.

Her message was fine. In Claude Tag, that reply means the channel's **Enable Claude Tag in this channel** switch is off. The off state can come from one of three places:

- It was set on the channel's own page in admin settings.
- The channel inherits it from its workspace.
- The channel inherits it from the **Slack** page, whose **Respond in all channels** switch is off.

An Owner or a Claude Tag admin can change it. Where the **Slack** page has a single **Respond in channels** switch instead of per-channel switches, the reply means that switch is off or the workspace is switched off.